Precise triggering conditions, integration with existing agents, a unique persona or style, custom tool combinations and very specific project patterns are the five needs that justify editing an AI-generated agent by hand. The recommended order is to have Claude generate the agent first and to refine it manually afterwards. This guidance for Claude Code plugin authors appears under "When to Edit Manually" in the AI-Assisted Agent Generation Template, which belongs to the plugin-dev plugin in the anthropics/claude-plugins-official repository.